**What comes back if someone types a bad model name into our rate limit lookup tool? An empty list?**

You get an error rather than an empty `data` array. When the `model` query parameter sent to `/v1/organizations/rate_limits`, the organization endpoint of Claude's Rate Limits API, matches no rate limit group, the response is a 404. Have your tool catch that status and report that the model string wasn't found in any group.

A model that your organization has access to won't trigger it, because any such model matches its group. A rate limit group of type `model_group` is a set of model IDs and aliases sharing the same limits, and a successful lookup returns only the entry for the group containing the model you asked about.